The primary release manager of a Model Context Protocol (MCP) release opens the vote on each critical fix proposed after hard freeze, the stage from 1 month before release when only such fixes may change the specification. It is a recorded vote of all eligible Core Maintainers, and it can take place outside the review window. The primary release manager can shorten the seven-day voting period, but must notify all eligible Core Maintainers of the deadline and the reason. More than half of the Core Maintainers must approve the fix.